**A prompt lingers for a subagent that already stopped (Managed Agents)**

If the server closes a subagent's tool call, a thread status change may be the only trace in the Claude Managed Agents stream. To avoid keeping that call pending, the Python reference loop (beta, Python 3.11+, `anthropic` 2.19.0+) reacts to `session.thread_status_terminated`, and to `session.thread_status_idle` unless its stop reason is `requires_action`, by removing that thread's entries from `calls`, its table of pending calls:

```python
for call in list(calls.values()):
    if call.session_thread_id == thread_id:
        del calls[call.id]
```

The comparison works because tool-use and thread status events both include `session_thread_id`.